**We have no CA of our own and no rule about where a CA key lives. What's the MCP tunnel certificate route for us?**

That points to the setup token option, which applies when neither own-certificate option fits. In a Claude Enterprise MCP tunnel, the proxy (`mcp-proxy`) needs a server certificate from a certificate authority (CA) that the tunnel trusts. The stack's setup component can create both the CA and that certificate, then add the CA with an Owner's setup token through the tunnel certificate API, which is in beta.

The CA key ends up in the deployment. This option also doesn't suit `kubectl apply`, Kustomize, several clusters sharing one CA, or a deployment without access to `api.anthropic.com`. If none of those applies, tell the Owner that you need a setup token.